The accessibility rule in the output contract of `k12-lesson-differentiation`, Anthropic's skill for adapting a lesson into tiered versions (repository `anthropics/k12-teacher-skills`), starts from the assumption that "the pages get photocopied." It requires meaning to live in the words and never in color, position or decoration alone. Color is not prohibited: the rule says it "is welcome, just never the only carrier of meaning."